**Reviewing app acquisition on Snapchat Ads**

Aggregate reports are the input for reviewing how an app acquires users through Snapchat Ads, how its install-to-event funnel looks, and how its app attribution is set up. Within Snapchat Ads – Automations.app, a plugin in the Claude marketplace on claude.com, those three reviews are handled by the skill called snapchat-ads-app-measurement.